The founder of a two-person recipe app opens her cost dashboard and sees more than a hundred dollars for a day when only a few testers were active. She assumes something ran out of control.

The dashboard is misreading the unit. It draws on the Claude API's legacy Get Cost Report endpoint, `GET /v1/organizations/cost_report`, where `amount` is a decimal string in the lowest currency units, such as cents:

```json
{
  "amount": "123.45",
  "currency": "USD"
}
```

That pair of fields represents $1.23, not $123.45. Her dashboard should parse the string as a decimal number and divide by 100 before showing dollars. No currency conversion is needed, because the `currency` field is currently always `"USD"`. The endpoint is part of the legacy Usage and Cost API, and new integrations should use `GET /v1/organizations/analytics/cost` instead.